**Q: Which connector does the knowledge-work marketing plugin include for marketing analytics, and what are the alternatives?**

Supermetrics is the MCP server included for the Marketing analytics category of the marketing plugin in Anthropic's GitHub repository anthropics/knowledge-work-plugins. Three other options are listed: Google Analytics, Mailchimp and Semrush. The plugin files write this category as `~~marketing analytics`, a placeholder for whatever marketing analytics tool the user connects. Each of the three alternatives shows up in other categories of the plugin's `CONNECTORS.md` too. Google Analytics is an option for Product analytics, Semrush for SEO, and Mailchimp for both Marketing automation and Email marketing.